**`client.beta.sessions.events.stream` in multiagent sessions**

`client.beta.sessions.events.stream` is a Python SDK context manager that yields events from a Claude Managed Agents (beta) session as they happen. Three event types track a coordinator and its team. `session.thread_created` marks a spawned thread and carries `agent_name`. `agent.thread_message_received` marks a teammate's report and carries `from_agent_name`. `session.status_idle` is the cue to break out of the loop.

```python
BETAS = ["managed-agents-2026-04-01"]

with client.beta.sessions.events.stream(session.id, betas=BETAS) as stream:
    for ev in stream:
        if ev.type == "session.thread_created":
            print(f"[spawn] {ev.agent_name}")
        elif ev.type == "agent.thread_message_received":
            print(f"[report] {ev.from_agent_name} returned")
        elif ev.type == "session.status_idle":
            print("[done]")
            break
```